**MCP tunnels: supported APIs on the Claude API**

MCP tunnels, the Claude Platform feature that links a workspace to private Model Context Protocol (MCP) servers, work through two APIs on the Claude API.

| API | Status | Models |
| --- | --- | --- |
| Messages API | Research preview | All models |
| Claude Managed Agents | Research preview | All models |

The two entries match on both counts. Neither API has a more advanced status than the other, and neither one narrows the set of models that can use a tunnel.